**Decision guide: does this belong in the client's update?**

The `status` skill in Anthropic's legal-clinic plugin (repository anthropics/claude-for-legal) starts from the observation that clinics produce status updates in enormous numbers, for clients, professors, co-counsel and courts, and that one case with one set of facts calls for completely different documents. Material that suits a professor can therefore be wrong for a client. These questions reflect the skill's rules for its client-facing mode.

**Is it legal analysis?** Leave it out. The skill tells Claude that the client does not need the IRAC, the legal analysis of the case.

**Is it a weakness in the client's case?** Leave it out unless the time has come to have that conversation. Whether that time has come is the professor's call, and a status update is not where it gets decided.

**Is it jargon?** Replace it with ordinary words. "The responsive pleading was submitted" is the skill's example of what to avoid, and its preferred version is "We filed your answer with the court on [date]".

**Would a worried non-lawyer follow it?** The skill assumes the client is probably stressed and may not know how legal process works, so each sentence should make sense to that reader.

**Is it at the right reading level?** The level comes from the plain-language standards in the plugin's configuration file, `~/.claude/plugins/config/claude-for-legal/legal-clinic/CLAUDE.md`. The default is 6th grade.